Reading the `ServiceAccountWorkspaceMember` response object of the Claude API, one finds five `WorkspaceRole` values listed for its `workspace_role` field: `"workspace_admin"`, `"workspace_billing"`, `"workspace_developer"`, `"workspace_restricted_developer"` and `"workspace_user"`. A service account can hold only four of them. The one that is off limits to service accounts, despite its place in the list, is `workspace_billing`.